**Reading the Drata plugin's tool names**

A plugin in the Claude marketplace can list the tools that it makes available to Claude. The Drata plugin lists 24, and they share one naming scheme: the prefix "Drata_", then a verb, then the kind of record in the Drata platform that the tool acts on. Five verbs are used: create, delete, get, list and lookup. Sorting the tools by verb gives a compact view of the set.

The *create* group has four members. Drata_createControl, Drata_createEvidence, Drata_createRisk and Drata_createVendor correspond to controls, evidence, risks and vendors.

The *delete* group is also four strong, but it is not a mirror image of the create group. It consists of Drata_deleteEvidence, Drata_deleteEvidenceArtifact, Drata_deleteRisk and Drata_deleteVendor. Evidence, risks and vendors appear on both sides. Controls have a create tool with no matching delete tool on the listing, while evidence artifacts have a delete tool with no matching create tool.

The *get* group is smaller, with three tools: Drata_getCompany, Drata_getEvidence and Drata_getVendor. The *lookup* verb occurs once, in Drata_lookupUserIdentity.

Those four groups account for 4 + 4 + 3 + 1 = 12 tools. The remaining 12 all use the verb *list*, so half of the Drata plugin's tools are list tools.